**Blocking a tool call that the user doesn't want (Claude Agent SDK)**

When a user doesn't want an action to happen, the application stops the tool from running and gives Claude a reason. That reason reaches Claude, which may then attempt the task another way. The approval callback does this by returning a deny result with a message: `{ behavior: "deny", message: "User rejected this action" }` from `canUseTool` in TypeScript, or `PermissionResultDeny` from `can_use_tool` in Python. Below, `ask_user` stands in for the application's own prompt UI.

```python
async def can_use_tool(tool_name, input_data, context):
    approved = await ask_user(f"Allow {tool_name}?")

    if not approved:
        return PermissionResultDeny(message="User rejected this action")
    return PermissionResultAllow(updated_input=input_data)
```